Dev is rolling out company sign-in for Claude Code and has policy fragments scattered across three tickets. He wants one file that points machines at the company server, lets Claude Desktop pass policy, and stops host apps from widening access as far as possible.

For a Claude apps gateway fleet, that is a Claude Code managed settings file. The merge opt-in accepts parent settings (settings an app passes when starting Claude Code), and the five `allowManaged*Only` locks sit next to their allowlists:

```json
{
  "forceLoginMethod": "gateway",
  "forceLoginGatewayUrl": "https://claude-gateway.internal.example.com",
  "parentSettingsBehavior": "merge",
  "allowManagedPermissionRulesOnly": true,
  "allowManagedMcpServersOnly": true,
  "allowManagedHooksOnly": true,
  "allowedMcpServers": [{ "serverUrl": "https://mcp.internal.example.com/*" }],
  "sandbox": {
    "network": {
      "allowManagedDomainsOnly": true,
      "allowedDomains": ["github.com", "*.npmjs.org"]
    },
    "filesystem": {
      "allowManagedReadPathsOnly": true,
      "denyRead": ["~/"],
      "allowRead": ["~/projects"]
    }
  }
}
```

Dev substitutes his own gateway URL, MCP servers, domains, and paths. Three locks are top-level keys, while the other two nest under `sandbox.network` and `sandbox.filesystem`.